**Q: I'm drafting a Phase 3 protocol with Anthropic's clinical-trial-protocol skill. What am I supposed to write about stopping the study early?**

A: The skill, in the anthropics/healthcare GitHub repository, includes an asset named FDA-Clinical-Protocol-Template.md. It is a suggested format for NIH-funded Phase 2 and 3 trials run under an Investigational New Drug (IND) or Investigational Device Exemption (IDE) application. Section 10.1.2, Study Discontinuation and Closure, asks you to list the possible reasons for terminating or temporarily suspending the study. Its examples are a decision by the Principal Investigator (PI), a sponsor or funder decision, regulatory or other oversight bodies, review of serious, unexpected and related adverse events, noncompliance, and futility.